Control, track, prove is Anthropic's framework for managing Claude Code on Google Cloud, described in an article dated October 27, 2026. The control lever governs and apportions usage and costs. The track lever lets an organization visualize that spend. The prove lever maps usage to return on investment (ROI). For proving value, Anthropic says the Claude Code metrics that platform engineers care most about fall within three dimensions: usage, developer satisfaction and impact.